**Concept documents of zoom-meeting-sdk-windows**

The zoom-meeting-sdk-windows skill in the partner-built Zoom plugin lists two documents under Concepts, its category for why and how. SDK Architecture Pattern (`concepts/sdk-architecture-pattern.md`) gives the universal implementation pattern, and the skill routes the question "How do I implement [feature]?" to it. Singleton Hierarchy (`concepts/singleton-hierarchy.md`) is a navigation guide for the services of the Zoom Meeting SDK for Windows and goes 4 levels deep.